**Q: After `/clear`, I store `new_conversation_id` from `ConversationResetMessage` as my new session ID. That's the right one, yes? (Python Agent SDK.)**

No, neither ID on that message is the new session ID. `ConversationResetMessage` is emitted by the Python Agent SDK (`claude-agent-sdk`, version 0.2.137 or later) when the conversation is replaced without ending the connection.

```python
@dataclass
class ConversationResetMessage:
    new_conversation_id: str
    uuid: str
    session_id: str
```

`new_conversation_id` is an opaque identifier for the fresh conversation, separate from the new `session_id`. The message's own `session_id` names the session that was reset, meaning the old one. To get the new `session_id`, read it from the `ResultMessage`, the final result message, of the `/clear` turn.